Claude Platform on AWS, Amazon Bedrock and Amazon Bedrock (bedrock-runtime) differ in which APIs OpenTelemetry tracing covers. The first has it for the Messages API and Managed Agents, while the two Bedrock platforms list just the Messages API. OpenTelemetry is a vendor-neutral standard for recording a request as a trace. The difference concerns APIs and not models, since each listed API supports all Claude models.